**Can't find the configuration window in Claude Desktop to enter our Claude for Government address. Where is it?**

It stays hidden until developer mode is on. Open the **Help** menu, pick **Troubleshooting**, choose **Enable Developer Mode**, and confirm the prompt. On Windows, look for **Help** inside the application menu (☰) on the sign-in screen. Claude Desktop then relaunches with a new **Developer** menu, which is where you open the built-in configuration window. Should you come back later and find no **Developer** menu, go through the same **Enable Developer Mode** steps again.